Stopping every background agent in Claude Code takes one shortcut, Ctrl+X Ctrl+K, and since version 2.1.290 the permission prompts those agents raise display it. The release also dealt with sessions left without their scheduled task. Roughly 20 seconds afterward they land in Completed, and updating or shutting them down is allowed while they are idle. This second change applies to background sessions.